**Distinguishing notices from Claude's replies in Claude Code**

Errors, warnings and notices share the Claude Code conversation with the text that Claude writes, and a reader needs to separate the two. The December 4, 2026 release, Claude Code 2.1.337, addressed this by changing how the majority of these messages begin, though not all of them. The symbol placed at their start is ∷.